Grace is on call for a recipe app when an alert fires: a request to continue a paused Claude API response came back with HTTP status 529. She wonders whether the saved continuation value is now worthless and the user must start over.

It is still good. The Claude API beta Messages error `resumption_token_check_unavailable` means the server cannot check `resumption.token` for a temporary reason. The token stays usable, and the remedy is to send the same request again.

The status code sets this error apart from the four other listed resumption errors. `resumption_request_changed`, `resumption_token_invalid`, `resumption_token_required` and `resumption_token_unusable` all return HTTP 400, and each asks the caller to alter something. Grace adds a branch that keeps the token and resends the request unmodified when this 529 error code appears.